**To compare two screenshots against a spec, I planned one user message per attachment. Is that how it has to work in Rust?**

It doesn't have to be split up. With the Anthropic Rust SDK (beta), a single user message can hold several images, a document and your question, all in the array given to `MessageParam::user([...])`:

```rust
let chart = tokio::fs::read("chart.png").await?;
let question = MessageParam::user([
    ImageBlockParam::from_bytes(chart, Base64ImageSourceMediaType::Png).into(),
    ImageBlockParam::from_url("https://example.com/photo.jpg").into(),
    DocumentBlockParam::from_file_id("file_abc123").into(),
    ContentBlockParam::text("How do these compare?"),
]);
```

Watch the endings. Every `ImageBlockParam` and `DocumentBlockParam` finishes with `.into()`, whereas the text block from `ContentBlockParam::text(...)` is placed in the array without it.